Shoppers on an online furniture store sometimes see the chat helper fail during peak times, and the logs show "server overloaded" errors from the Claude API. The store's company already holds a Priority Tier capacity commitment for a specific model version, but the chat service sends `service_tier="standard_only"`.

Priority Tier is the service tier that the Claude API prioritizes over all other requests, and this prioritization helps minimize "server overloaded" errors even at peak times. It reduces such errors without promising to eliminate them. To use it, the developer calls the committed model and changes the Messages API parameter to `service_tier="auto"`, which draws on Priority Tier capacity when available. This fix is open only to organizations with an existing commitment: service tiers are legacy, and new commitments are no longer sold.